Help from a low-priced model is not free to use: the strong model receiving it spends its own tokens taking it in, roughly an order of magnitude's worth as measured on representative benchmark evals. For a Claude-powered app, this overhead defeats the hoped-for saving. It explains why the lead-plus-helper design, known as addition in an eval-driven cost-reduction search, does not cut cost. Cheap tokens pay only when the cheap model does the work instead of the lead.